`web_fetch` and its companion `web_search` are the web tools of Claude Managed Agents, and both run on Anthropic's servers. How far they reach depends on the session's environment, the reusable template that configures its container. There are three cases. With `limited` (deny-by-default) networking, the environment's `allowed_hosts` list applies to both tools. With `unrestricted` networking, the environment does not limit them. With a self-hosted environment, where tool execution such as `bash` happens in the developer's own infrastructure, they are not limited either.